**How to pull Addepar data for a rebalance review**

These are the steps that the portfolio-rebalance-review skill, in Anthropic's Claude for Financial Advisors plugin, sets for Claude when a household's portfolio data comes from Addepar.

**Turn lookthrough off for drift.** Drift analysis compares current allocation with targets such as those in the client's IPS (investment policy statement). Lookthrough decomposes a fund into its underlying constituents, and the skill treats that as a separate risk-review lens. An IPS names its sleeves, the allocation categories, at the fund-commitment level. A query with lookthrough on returns an incompatible set of buckets and gives no warning that it has done so.

**Group by `direct_owner`.** The key `account` is not a valid grouping key, and using it produces an error.

**Check the live tool schema before requesting tax lots.** A tax-lot value goes into `groupings` only if the schema actually documents one. Cost basis and lot-level fields are not confirmed to exist on every Addepar deployment.

**State any gap in lot data.** If the schema has no tax-lot support, or the returned columns lack cost basis, Claude is to say so explicitly. Presenting fabricated lot data is ruled out. This feeds the skill's "Completeness" gate.

**Ask about what the platform does not hold.** Claude asks the advisor whether the household has held-away accounts, such as a spouse's 401k or assets at another custodian, that matter to wash-sale coordination or to the overall allocation picture. This question is part of the review whichever system supplies the data. If such accounts exist, Claude requests the holdings manually, since there is no connector for outside accounts.